Lecture notes run long, and a study-aid startup knows that its tracing backend has a size ceiling. Its Go developer is scripting the export of Claude API traces and needs to keep what Anthropic sends under that ceiling.

The setting belongs in the request that creates the telemetry destination, the record of an observability platform's OTLP endpoint and credentials. Set `traces.max_content_bytes` to a size in bytes that the platform accepts. The spelling depends on the SDK language: C# and Go use `Traces.MaxContentBytes`, while Java and PHP use `traces.maxContentBytes`. The unit is bytes, whereas the Claude Console's field, **Maximum content size in MB**, uses megabytes for the most content sent in each span.

The telemetry destinations API covers later upkeep too. Its other methods list, test, change, or delete destinations, and add or remove one workspace.